# Before and after: a recipe tagger moves to Claude Sonnet 5.6

A Python service tags recipes through the Claude Messages API and ran with thinking off on its previous model. Its first attempt on Claude Sonnet 5.6 changed only the model name:

```python
response = client.messages.create(
    model="claude-sonnet-5-6",
    max_tokens=4096,
    thinking={"type": "disabled"},
    messages=[{"role": "user", "content": recipe}],
)
```

This call returns a 400 error. Adaptive thinking is always on for Claude Sonnet 5.6, so the `"disabled"` type fails, as does `"between_tools"`, and no effort level changes that. The working version drops `thinking` (`Thinking` for C# and Go callers) and starts at `low` effort, the setting under `output_config` that controls token spending:

```python
response = client.messages.create(
    model="claude-sonnet-5-6",
    max_tokens=4096,
    output_config={"effort": "low"},
    messages=[{"role": "user", "content": recipe}],
)
```

Two follow-up checks remain.

The first is calibration. Effort levels on Claude Sonnet 5.6 are calibrated differently from those on Claude Sonnet 5.5, so a level that tested well earlier needs testing again. Services that never set effort are affected as well, because the `medium` default is one level below that of earlier Sonnet models that support effort. Claude Opus 5.5 has the same one-level drop relative to Claude Opus 5 and earlier Opus models.

The second is the output limit. Thinking now counts toward `max_tokens`, and Claude Sonnet 5.6 can exhaust the limit before giving any answer, especially at `max` effort. If that happens, the team can lower effort or raise the limit as far as 128,000 tokens, streaming the response once the limit is large.